Subscribers to a birdwatching club's digest nearly received a blank email. The Python job behind it bundles the month's field survey PDFs, submits them to Claude with the Message Batches API, and sends the digest on the very next line. Here `requests` is the list of batch entries:

```python
message_batch = client.messages.batches.create(requests=requests)
print(message_batch)
```

What `client.messages.batches.create` returns is a message batch object. Batches process asynchronously, so the call returning does not mean that Claude's summaries of the surveys are ready. Results become something to fetch only once processing ends.

The fix is to separate the steps. The job submits the batch and keeps the returned object, checks the batch's progress, and retrieves the answers after processing has ended. Only then does it compose the digest. When a volunteer wants one survey answered in the response itself, `client.messages.create` is the call to use.